`chat_cowork_unified_metrics` in List User Activity (`GET /v1/organizations/analytics/users`, Claude Enterprise, `read:analytics` scope) covers activity under Chat and Cowork unified, Cowork's features inside claude.ai chat. These distinct counts in it are approximate in date-range mode, with typical error under 2%:

- `chat.distinct_files_uploaded_count`
- `chat.distinct_projects_used_count`
- `chat.distinct_skills_used_count`
- `sessions.distinct_connectors_used_count`
- `sessions.distinct_plugins_used_count`
- `sessions.distinct_session_count`
- `sessions.distinct_skills_used_count`
- `sessions.sessions_with_file_edits_count`

They are null on aggregated rows where a distinct count cannot be computed.